Porting an eval runner to Ruby for a Claude-powered newsletter-subject-line tester, a developer is tempted to skip the approval check as boilerplate and have the coding agent refresh the stored hash whenever it edits the script.

A hand-written replacement for the Claude API skill's `runner-scaffold.mjs` has to carry that check, called the harness-integrity gate. It computes a sha over the runner file plus `_state.json.harness_paths` and refuses to run on a mismatch until the user re-approves. The approval is the human's to give and never the agent's, exactly as with the scaffold's `--approve-harness` flag.

The Ruby version also keeps the scaffold's other properties: the `--variant`, `--model` and `--reps` flags, filenames that include the repetition number (`traces/<id>_rep<k>.json`) with resume, backoff, a wall-clock ceiling per case and a failure sidecar.